A gym owner has two underperforming ads and is tempted to treat them alike, either by rewriting both or by paying more for both. The membership ad has run for months and draws fewer taps each week. The personal-training ad gets plenty of taps, but hardly anyone signs up.

According to the diagnostics reference of the ad-manager skill in Anthropic's Small Business plugin, these need different handling.

If frequency (times the average person saw the ad) is climbing while CTR (click-through rate) falls, the signal is creative fatigue. The same people keep seeing the same ad and have stopped noticing it. The fix is new creative, not more money.

Strong CTR with weak conversion means the ad is doing its job while the landing page or the offer is not. The reference's instruction is short: "Do not touch the ad." For personal training, attention belongs on the page and the offer.